Remembering that a person already approved a site saves repeated prompts, but some pages cannot be tied to any site. A tab on `about:blank` or on a browser error page has no host, and at times the URL is absent altogether. In each of these situations, put the question to the approver again. The value to inspect is `ctx.tabURL`, passed to the `confirm` option of the browser toolset (`browser_toolset_20260801`) in the beta helpers of the Anthropic TypeScript SDK.